# Worked example: a vendor DPA with no transfer mechanism

Suppose an in-house privacy counsel uses the dpa-review skill, from the privacy-legal plugin in Anthropic's claude-for-legal repository, on a vendor's Data Processing Agreement (DPA). The agreement contemplates cross-border data transfers along two corridors, meaning two origin/destination pairs. It provides a transfer mechanism for the first corridor and none for the second.

Because the DPA contemplates cross-border transfers, the skill directs Claude to research the transfer mechanism requirements that are currently operative, and to do so for both corridors. For each pair, Claude works out which regime applies, whether an adequacy decision is in force, which mechanism is required or available, whether a transfer impact assessment or equivalent is required, and what supplementary measures may be needed.

The second corridor meets the skill's condition for a red rating. An international transfer exists and the mechanism is missing, so the issue is marked 🔴, on the ground that "there is no lawful transfer mechanism."

Suppose also that the research shows a Transfer Impact Assessment is required for the first corridor. Claude's job under the skill is to flag that need. The skill does not carry out the assessment itself.

Finally, imagine that the vendor proposes a term outside the fallbacks, which are the acceptable positions recorded in the team's playbook. The skill does not decide whether the company should accept such a term. It has Claude route the term per the escalation table.